A `tool_result` with `is_error: true` is one of two ways for a harness, the code executing tool calls, to answer a Claude Sonnet 5.5 call whose tool or parameter name is slightly off. The error result should state the exact expected name, and the model usually fixes the call on its next turn. The other way is to accept the call outright, provided the match is unambiguous, even when the letter case is wrong.